**The srt resolved-address check and allow-listed IP literals**

The resolved-address check in Anthropic Sandbox Runtime (srt) does not touch allowlist entries that are IP literals. A hostname may also resolve to an otherwise-denied address when that literal, on that port, is in `allowedDomains`, although an IP literal in `deniedDomains` still wins. No separate carve-out list exists. Where `/etc/hosts` maps `myapp.test` to a local server, the allowlist is:

```json
["myapp.test", "127.0.0.1:3000"]
```

`localhost` and names under `.localhost` resolve to loopback or an allow-listed literal and nothing else.